**Two AWS routes, two custodians of retained data**

Claude Platform on AWS and Amazon Bedrock treat retained data differently. With Claude Platform on AWS, as with the Claude API generally, Anthropic handles it. With Amazon Bedrock it remains within the cloud provider's environment, which is also how Google Cloud's Agent Platform works, and retention is enabled by following the provider's own documentation. Choosing among them changes where the data sits but removes nothing: models such as Claude Opus 5.6 need 30-day retention wherever they are offered, unless the organization qualifies for zero data retention. That is the Covered Model requirement.